**What exactly is the Microsoft 365 connector for Claude, and which apps does it cover?**

It is an MCP connector that links Claude with Microsoft 365. Once connected, Claude has access to the user's documents, communications and calendar. Anthropic announced it on October 16, 2025, and named four Microsoft products that Claude works with through it: SharePoint, OneDrive, Outlook and Teams. SharePoint and OneDrive supply documents, Outlook supplies email threads, and Teams supplies chat conversations, channel discussions and meeting summaries.